Clicking through a tailoring shop's measurement program already works, and now Claude needs to fill in sleeve lengths. The developer is unsure what to call the text-entry handler in the TypeScript class that operates the desktop.

That class is a driver for the computer toolset (`BetaAbstractComputerToolset20260801`, in beta in the TypeScript and Python SDKs). The computer use tool named `type` is spelled `type_` in TypeScript, with a trailing underscore, and the text to enter arrives as `input.text`:

```typescript
protected override async type_(
  ctx: BetaToolsetCallContext,
  input: BetaComputerTypeInput
): Promise<void> {
  await this.display.type(input.text);
}
```

`this.display` is the shop's own desktop wrapper. Adding the method brings an obligation. A driver implementing `type`, `key` or `hold_key` must receive a `confirm` callback, the function that approves calls. Without it the constructor raises a configuration error, unless `configs` turns those tools off.